The `ExtraFields` map, reached as `res.JSON.ExtraFields` on an Anthropic Go SDK response, stores whichever JSON properties the struct has no declaration for. Its type is `map[string]respjson.Field`, so looking up a key yields the same kind of metadata value that declared properties have, and `.Raw()` returns the JSON text. It is handy for Claude API features the SDK doesn't include yet.

```go
body := res.JSON.ExtraFields["my_unexpected_field"].Raw()
```